**Q: In plugin-dev's quick-check.sh example, am I reading it right that the script never blocks anything?**

That reading is correct. The quick-check.sh example in the hook-development reference of Anthropic's plugin-dev toolkit for Claude Code exits 0 on both paths:

```bash
#!/bin/bash
input=$(cat)
command=$(echo "$input" | jq -r '.tool_input.command')

# Immediate approval for safe commands
if [[ "$command" =~ ^(ls|pwd|echo|date|whoami)$ ]]; then
  exit 0
fi

# Let prompt hook handle complex cases
exit 0
```

A Bash command matching `^(ls|pwd|echo|date|whoami)$` is approved immediately. Anything else also exits 0, leaving complex cases to the prompt hook (an LLM-evaluated hook) configured beside it. The reference describes the split this way: the command hook quickly approves obviously safe commands, and the prompt hook analyzes everything else.